Blocking every marketplace would shut out sources that an organization's policy never named. For that reason, Claude Code v2.1.277 or later drops a wholly invalid `blockedMarketplaces` value in managed settings and issues a warning. Entry-level problems are handled separately: a malformed entry is removed while the others remain enforced. An entry that parses yet can never match, for example one whose `hostPattern` regex fails to compile, stays in place with a warning and blocks nothing until corrected, with marketplace restrictions still active. On versions before v2.1.277, any invalid entry or value cost the entire key.